**What Claude API rate limits count**

Rate limiting on the Claude API currently looks at three quantities over each minute: how many requests are made, how many input tokens are used, and how many output tokens are used. Request volume is called requests per minute (RPM). The two token measures are input tokens per minute (ITPM) and output tokens per minute (OTPM). An application that stays under its request limit can still be rate limited by going over either token limit.